`inference.provider` set to `gateway` is one example of a server setup that stops a risk detection check on a self-hosted Claude Managed Agents server. When setup stops a check, the risk detection page in the console says "Last check couldn't start", and the reason is recorded in the server log. The wording changes with the server's history: if an earlier check completed, the page shows **Failed** instead.